Which identity is calling, which tenant does it belong to, and which application was its token issued for? A tightly scoped Workload Identity Federation rule for Azure workloads on the Claude API checks all three. The managed identity's complete object ID goes in `claims.oid`, and the Microsoft Entra tenant ID goes in `claims.tid`. For the third check, decode a real token and set `audience` to its exact `aud` value, so that a token meant for another application is rejected. These fields together make up the federation rule's `match` block.